When a brokered Microsoft Entra ID sign-in in Claude Desktop on 3P goes wrong on a Mac, the broker's recent diagnostics can be read from the unified log. Running the following in Terminal returns entries from the past hour:

```
log show --predicate 'subsystem == "com.microsoft.CompanyPortalMac"' --last 1h
```

The subsystem `com.microsoft.CompanyPortalMac` identifies the writer of those entries, the Intune Company Portal app. On macOS, that app works with the Microsoft Enterprise SSO plug-in to supply the OS identity broker, the system's native Microsoft sign-in component.